**`beta_async_tool`: import, decorator and naming rule**

`beta_async_tool` is a decorator exported by the `anthropic` Python package alongside `AsyncAnthropic`. Applied to an `async def` function, it makes that function a custom tool that the Claude Managed Agents session tool runner can execute. The function has to carry the same name as the custom tool declared on the agent, so a tool declared with `"name": "run_tests"` is implemented as `run_tests`.

```python
from anthropic import AsyncAnthropic, beta_async_tool

@beta_async_tool
async def run_tests(test_path: str) -> str:
    return "All 42 tests passed."
```